**Q: Isn't a memory store just a session's scratch space that goes away with the session?**

No. In Claude Managed Agents, a memory store (public beta, IDs starting with `memstore_`) is scoped to the workspace. It holds small text documents that persist across sessions, and a session gets access when the store is listed in its `resources[]`. In Python:

```python
session = client.beta.sessions.create(
    agent=agent.id,
    environment_id=environment.id,
    resources=[
        {
            "type": "memory_store",
            "memory_store_id": store.id,
        }
    ],
)
```

Here `store` is the store you created earlier. Pass the same ID when creating a later session and that session mounts the same documents. The attachment has to be made at session creation.